# Command reference: three commands for an MCP tunnel domain or ID correction

Each command below belongs to a different kind of Claude Enterprise MCP tunnel install. For research preview tunnels, they apply on release 3.0.0 or later.

## Helm without Argo CD, certificate issued by setup

```bash
helm upgrade mcp-tunnel \
  oci://us-docker.pkg.dev/anthropic-public-registry/charts/tunnel:<chart-version>@<chart-digest> \
  -n mcp-tunnel \
  -f values.yaml --set setup.force=true &&
  kubectl -n mcp-tunnel rollout status deployment/mcp-tunnel &&
  kubectl -n mcp-tunnel get pods -l app.kubernetes.io/component=gateway
```

The two placeholders take the chart version and digest that you recorded. Chained with `&&`, the `kubectl` calls report the rollout's status and then list the gateway pods. Prepare the command in advance and run it immediately after removing the stored domain, because new pods can't start until setup passes. Replace `mcp-tunnel` if your install has another name.

## Docker Compose, certificate issued by setup

The setup component has two invocations, both run from the deployment directory immediately after the stored domain is removed. Operators with no setup token for the correct tunnel run:

```bash
docker compose run --rm -T setup
```

Operators who got such a token run:

```bash
(
  printf 'Setup token: '; read -rs API_TOKEN; echo
  export API_TOKEN
  docker compose run --rm -T -e API_TOKEN setup </dev/null
)
```

This version asks for the token, exports it as `API_TOKEN` and passes it to setup. Look for `init completed successfully` at the end of its log.

## Docker Compose, your own server certificate

```bash
sudo openssl x509 -in data/tls.crt -noout -ext subjectAltName
```

Setup isn't involved here. In addition to checking the certificate against the correct domain, run this on each host and compare the printed names with that domain. Any failed check calls for renewing the server certificate for the correct domain.